Priya is about to approve version updates for several plugins published under one GitHub username when she sees that the ownership check has gone red. The username is spelled exactly as before, so she wonders whether she can go ahead.

She should hold off. The `owner-liveness-sweep` action in anthropics/claude-plugins-community compares each owner login against a committed baseline that records the GitHub account id the login resolved to. When a recorded login now resolves to a different account id, the sweep raises `identity_changed`. Of its six finding classes, this is the only one that fails the run; the rest are reported or informational. Every marketplace entry under that owner needs review before any further bumps, so Priya reviews those listings first and leaves their pinned SHAs alone until that is done.